**An annotated environment template**

A team that shares one repository can keep a template of the variables needed for Claude Models on Google Cloud (Anthropic managed), where Anthropic operates the Claude API behind a Google Cloud project. The beta SDK clients and the `ant` CLI read the same names.

```bash
export ANTHROPIC_GOOGLE_CLOUD_PROJECT="my-project"
export ANTHROPIC_GOOGLE_CLOUD_WORKSPACE_ID="wrkspc_..."
```

**Line one.** The project ID uses the platform-specific name on purpose. `GOOGLE_CLOUD_PROJECT` is consulted when this variable is absent, yet `ant` doesn't treat it as a reason to use this platform. Setting the platform's own project, workspace ID or location, as a variable or a flag, is what does that.

**Line two.** Every workspace ID begins with `wrkspc_`. The Claude Console lists it under Settings > Workspaces, and anyone who lacks Console access has to get it from a colleague who has it.

**Left out: location.** `ANTHROPIC_GOOGLE_CLOUD_LOCATION` is `global` by default and should remain so.

**Left out: an endpoint.** SDK clients assemble the URL from project, workspace ID and location. Application code should never spell it out.

**Left out: `ANTHROPIC_WORKSPACE_ID`.** The shorter name looks interchangeable with line two and isn't. In `ant`, that variable and the `--workspace-id` flag send a header that the platform refuses. The flag that matches line two is `--google-cloud-workspace-id`.

**Left out: `ANTHROPIC_GOOGLE_CLOUD_BASE_URL`.** This variable sets the base URL, and while it is set a client no longer insists on a workspace ID. `ant` sends the Google token to the URL it names, and does the same for `--google-cloud-base-url`, so a value remaining from earlier work should be unset.